**`{"type": "self_hosted"}` and the duties that come with it**

`{"type": "self_hosted"}` creates a Claude Managed Agents (beta) environment whose container is the developer's responsibility. In Python:

```python
client = anthropic.Anthropic()

environment = client.beta.environments.create(
    name="self-hosted", config={"type": "self_hosted"}
)
```

Lifecycle, hardening and networking of the container, all handled by Anthropic under `cloud`, pass to you. The recommended hardening has three parts: run as non-root, make the root filesystem read-only, and drop capabilities.